# Design note: two Claude Agent SDK entry points for a support tool

**Context.** The tool has a serverless function that summarizes one ticket per invocation, and a chat panel where staff talk with Claude.

**Summarizer: single-shot.** The function performs a single task, which is what a single-shot call is for. It gives `query()` one prompt string, and the call is over once Claude has answered. If someone later asks a follow-up about the same summary, the finished call cannot take it. The function starts a new call that resumes the session.

**Chat panel: streaming input.** The panel keeps one session open and sends several messages to it. The interface shows one answer under each question, so every message needs its own response. The panel therefore sends a message only after the result message of the previous response has arrived.

**Reading output.** Claude's text and the result message are identified differently in the two SDK languages:

| What to find | TypeScript | Python |
|---|---|---|
| Claude's message | `message.type === "assistant"` | `isinstance(message, AssistantMessage)` |
| Blocks to loop over | `message.message.content` | `message.content` |
| Text block | `block.type === "text"` | `isinstance(block, TextBlock)` |
| Result message | `message.type === "result"` | `isinstance(message, ResultMessage)` |

The Python classes are imported from `claude_agent_sdk`:

```python
from claude_agent_sdk import AssistantMessage, ClaudeSDKClient, ResultMessage, TextBlock
```

The TypeScript path has `message` twice and the Python path has it once, which matters when porting code between them. In either language the result message has a `subtype`, such as `success`. The panel logs that value and then releases the next message from the user.